The v1 migration guide for the Anthropic Python SDK lists the breaking changes that apply when upgrading from a 0.x release to v1. It is kept on the `main` branch of the `anthropics/anthropic-sdk-python` repository on GitHub, at https://github.com/anthropics/anthropic-sdk-python/blob/main/MIGRATION.md. Its audience is any project that calls the Claude API through a 0.x version of the `anthropic` package and plans to upgrade.